**Our internal network runs on public IPv4 space that we've owned for decades. I heard Claude Code rejects any Claude apps gateway on a public IP. Are we stuck?**

Not necessarily. Claude Code accepts a gateway on public IPv4 space that your organization owns if you declare the block in the `gatewayInternalNetworks` managed setting. The condition is that the gateway and the user's machine both sit inside that same block.

If no single block covers the gateway and the users' machines, the declaration won't help. In that case, give the gateway a private address: put it behind an internal load balancer or VPN, with a hostname that resolves only to private ranges.